**Who do I talk to about a Custom tier for the Claude API? We access Claude Models on Google Cloud, the Anthropic managed offering, if that matters.**

It does change the step. Start at the Rate limits page of the Claude Console, `platform.claude.com/spending/rate-limits`, which shows your organization's current limits. In general, an organization that needs limits higher than the Scale tier contacts sales through that page. On Claude Models on Google Cloud (Anthropic managed) and on Claude Platform on AWS, use **Request higher limits** on the same page if you see it. On those two platforms, the page displays **Custom tier** for every organization, whatever its actual usage tier, so the label alone doesn't mean you already have custom limits.